`suppressNotificationStream` is a per-server setting in an MCP Inspector catalog, the file that lists the Inspector's servers. With the value `true`, the Inspector does not open the standalone `GET` notification stream. The default is `false`. The field applies only to Streamable HTTP connections in the legacy protocol era, which is the era an entry uses when `protocolEra` is left at its default.

```json
{
  "type": "streamable-http",
  "url": "https://api.example.com/mcp",
  "suppressNotificationStream": true
}
```